A QA engineer notices that her company's chat client shows only part of a Model Context Protocol (MCP) server's template catalog and downloads it again each time the menu opens. The parser reads the array of templates and throws away everything else in the reply.

The discarded fields concern paging and caching. The templates are MCP prompts, listed through `prompts/list`, which supports both. In specification version 2026-07-28, the example result has this shape, with the prompt entry shortened here:

```json
{
  "resultType": "complete",
  "prompts": [{ "name": "code_review" }],
  "nextCursor": "next-page-cursor",
  "ttlMs": 600000,
  "cacheScope": "public"
}
```

`prompts` holds the entries and `nextCursor` points to the next page. `ttlMs` and `cacheScope` are the caching fields; 600000 and "public" are the example's values. Her bug report asks for the client to read all three fields that follow the array.